Creating, fetching, editing, deleting, restoring and moving Evernote notes each has a tool named for it: `create_note`, `get_note`, `edit_note`, `delete_note`, `restore_note` and `move_notes`. Tasks, which Evernote keeps inside notes, have tools named `create_task`, `get_task` and `delete_task`. Both groups are part of the tool list shown for the Evernote plugin in the Claude marketplace, which connects an Evernote account to Claude.